Marisol builds the reporting pages for a regional food distributor, and she does the work in Evidence.dev with an AI coding agent at her side. She wants an add-on that is made for that tool and aimed at coding agents, and her manager has asked who makes it and whether it is official before she adds anything.

The Claude marketplace lists a plugin that fits, called Evidence Skills by Devkind. It provides Agent Skills for Evidence.dev and is intended for AI coding agents. Marisol can answer her manager's questions from the listing. The maker is Devkind. The listing carries the mark "Anthropic verified". The skills themselves are described as unofficial Agent Skills for Evidence.dev, so she reports both points together: the plugin is marked "Anthropic verified", and its skills are unofficial.